Eligible for zero data retention, with restrictions on Covered Models, and not eligible for HIPAA: that is the data handling status of `/v1/messages` requests that use `context_management` to have older turns summarized automatically. The summary comes back in the API response and makes its round trip statelessly. The Claude Platform feature behind this is threshold compaction, which remains a beta offered on a select set of models rather than on all of them.